# Troubleshooting: MCP event webhooks stopped arriving

**Applies to:** webhook subscriptions created with `events/subscribe` under SEP-3415, the MCP Events Extension (created 2026-10-05, status Final).

**Symptom.** The callback URL no longer receives POSTs, although upstream events continue.

**Possible cause: suspension.** An MCP server MAY suspend delivery after repeated failures, a state shown as `deliveryStatus.active: false`. The response to a refresh (calling `events/subscribe` again for the same subscription) MAY include `deliveryStatus`. Each server sets its own threshold. The implementation guidance is rate-based and not count-based, and its example is a failure rate above 95% across a rolling 60 minutes with a minimum of 100 attempts. On a server that follows it, a brief outage or a handful of failures on a quiet subscription does not trigger suspension, so look for a sustained problem.

**Check for a slow handler.** An attempt fails with `lastError: "timeout"` when the endpoint does not answer in time. The protocol has no parameter for this wait. It is up to the server, and values around 5 seconds are common. If the handler does heavy work inline, change it to persist or enqueue the event, return `2xx` promptly and finish the work asynchronously.

**Fix.** Repair the endpoint, then refresh the subscription. A successful refresh sets `active: true`, and the server goes back to retrying pending events.

**If the client never refreshes.** The result depends on the lifetime that the server granted:

- A subscription with a finite TTL expires when that TTL runs out.
- A no-expiry subscription (`refreshBefore: null`) never expires that way. The server MAY drop it after sustained delivery failure and SHOULD try to send a `terminated` envelope, the control message saying that the subscription no longer exists on the server.